**`source` and `name`: the usual causes of failed marketplace installs**

A plugin entry's relative `source` path and its `name` account for most failed installs from a new Claude Code plugin marketplace. The `source` goes wrong when the path is written from the wrong directory, since it has to start at the marketplace root, the directory that contains `.claude-plugin/`. The `name` goes wrong when the value in `marketplace.json` differs from the `name` in the plugin's own `plugin.json`.